`computer_20251124` is the earlier computer use tool, and Claude Fable 5.2 (`claude-fable-5-2`) and Claude Mythos 5.2 (`claude-mythos-5-2`) reject it almost everywhere. A request to these models that uses the tool returns a 400 error on every platform except Amazon Bedrock. This is one of the changes from Claude Fable 5.1 that can break code. The fix is to move to the computer use toolset.